**Q: I manage a small security team and I'm always trying to work out who has too much on their plate. I heard that the Defense.com plugin for Claude can show that as well as the threats themselves. Is that right?**

That's right. Defense.com Threat Analysis, a plugin in the Claude marketplace, lets you view team workload and assignments from your Defense.com portal in addition to open threats and security issues. Two of its tools are the relevant ones here: `get_workload_analysis` and `get_threats_by_assignee`. The marketplace listing puts the capability in one sentence, "View team workload and assignments", and it also names assignee as one of the plugin's filters, next to risk level, source type and keyword.